Writing an internal FAQ for staff, a technical writer wants a complete list of what Claude Desktop sends once her company enables usage analytics in its third-party (Desktop 3P) deployment.

A usage report contains only these items:

- a session count, one for each conversation in the Claude or Code tab
- input, output, cache read, and cache write tokens per conversation and model
- an estimated cost in US dollars per conversation and model
- the tab, such as `cowork`
- the model identifier, such as `claude-sonnet-5`
- the date and time of the activity
- a random conversation identifier
- a random app installation identifier, the same one that crash reports and product analytics carry
- the app version, operating system type and version, processor architecture, and the fixed product label `claude-desktop`

Anthropic ties each report to the user's Claude account.